Oleksandr leads a startup team whose product is a Rails application tested with RSpec. He is weighing a Ruby code intelligence tool for Claude Code and asks a practical question: can it be extended for the framework and testing library that his team relies on?

The Ruby LSP plugin for Claude Code has an extensible add-on system, a way for separate extensions to build on the Ruby Language Server that the plugin integrates. That system supports Ruby LSP Rails, RSpec and other community extensions. Both parts of Oleksandr's stack are therefore named among the supported add-ons. The core of the plugin, built on Shopify's open-source Ruby LSP implementation, provides features such as go-to-definition, find references and diagnostics, and the add-on system is how it is extended.